**Hallucination (AI models)**

A hallucination is an error in which an AI model makes something up. Anthropic, which makes the AI assistant Claude, uses the term for invented content that the model presents as true. A hallucination is often worse than an ordinary mistake because of how it is delivered: the AI appears very confident, and it may even try to convince the user that it is right. Anthropic works to make Claude's information accurate, but AI models still sometimes produce these errors.